**Q: I just installed Claude Code on a Linux box, and it fails with `Error loading shared library ld-linux-x86-64.so.2: No such file or directory`. Did I forget a dependency?**

More likely you have the wrong build. Claude Code ships Linux binaries for two C libraries, glibc and musl, and the installer may have downloaded the variant that doesn't match your system. Errors about missing shared libraries such as `ld-linux-x86-64.so.2` or `ld-linux-aarch64.so.1` right after installation are the symptom of that mismatch.

Find out which C library (libc) your machine uses:

```bash
ldd --version 2>&1 | head -1
```

Once you know whether the system is glibc or musl, remove the Claude Code installation and reinstall so that you get the matching binary.